**Location metadata: time zone, not city or region**

**Location metadata** is a switch in **Settings > Privacy** of Claude Desktop on third-party platforms (3P), version 20.10192.0 or later, that governs whether the app tells Claude the user's time zone. Claude is told each user's time zone so that it can work with that user's dates and times. Despite the switch's name, the app doesn't tell Claude the user's city or region, and that holds with the switch on as well as off.